**Q: I heard I can try the Orshot connector in Claude without entering a credit card. Is that so, and how do I begin?**

You heard correctly. Orshot's listing in the Claude marketplace says an Orshot account comes with 100 free credits every month and that no credit card is needed. Setup has three steps. First, connect the Orshot connector to Claude. Second, authorize it with your Orshot account. Third, ask Claude to do something with it; the listing suggests asking it to list your templates or to render your first image. By Orshot's estimate, getting started "takes a minute". Orshot is an API that generates images, PDFs and videos from templates.